# Decision guide: diagnosing a 404 from the Zoom REST API

The partner-built Zoom plugin for Claude, kept in Anthropic's knowledge-work-plugins repository, includes a common-errors reference for the Zoom REST API. It separates 404 Not Found responses by the numeric Zoom `code` in the response body, so that number decides the next step.

**Is the code `1001`?** The message reads like "User does not exist: user@example.com". The reference attributes this to passing a `userId` from a User OAuth app. Such an app should use the `me` keyword in the path, sent with the user's Bearer token:

```javascript
// WRONG (User OAuth app)
fetch('https://api.zoom.us/v2/users/user@example.com', {
  headers: { 'Authorization': `Bearer ${userToken}` }
});

// CORRECT (User OAuth app)
fetch('https://api.zoom.us/v2/users/me', {
  headers: { 'Authorization': `Bearer ${userToken}` }
});
```

**Is the code `300` with the message "Meeting not found."?** Four causes are listed:

1. The meeting was deleted.
2. The meeting expired, which happens 30 days after last use.
3. The meetingId is invalid.
4. The meeting's UUID was encoded wrongly.

**Does the UUID start with `/` or contain `//`?** If so, the fourth cause deserves a check. A UUID of that shape has to be double-encoded, meaning passed through `encodeURIComponent` twice, before it is placed in the URL:

```javascript
// UUID starts with / or contains // → double-encode
const uuid = '/xyzAbC123==';
const encoded = encodeURIComponent(encodeURIComponent(uuid));
fetch(`https://api.zoom.us/v2/meetings/${encoded}`, { headers });
```

When the encoding is already correct, deletion, expiry and an invalid meetingId remain as the listed explanations.